An engineering manager, Farah, is putting Model Context Protocol (MCP) milestones on her team's planning calendar. She sees that the MCP Governance Working Group measures itself at six and twelve months and is unsure which day the clock starts.

The charter of this group, which stewards MCP's governance documentation and community values, settles the question. The horizons of its success criteria run from the charter approval date recorded in the charter's Changelog, the table that logs each change to the charter. The calendar labels attached to them, six months by 2027 Q2 and twelve months by 2027 Q4, were written on the assumption of approval in November 2026. The Changelog records that Core Maintainers approved the charter on 2026-10-11. Farah should therefore count from the recorded approval date and read the quarter labels with their November 2026 assumption in mind.